An administrator at a design studio, Hana, wants to check on the invitation she arranged for a freelance illustrator. She writes a small script and puts the illustrator's email address at the end of the URL, assuming that an address identifies the invitation.

The Claude API's Get Invite endpoint, `GET /v1/organizations/invites/{invite_id}`, expects something else in that position. It takes one path parameter, `invite_id`, a string holding the ID of the invite to retrieve. A path parameter is a value written directly into the URL path. Hana replaces the email address with the invite's ID, a string such as `invite_015gWxCN9Hfg2QhZwTK7Mdeu`:

```bash
curl https://api.anthropic.com/v1/organizations/invites/$INVITE_ID \
    -H 'anthropic-version: 2026-10-21' \
    -H "Authorization: Bearer $ANTHROPIC_API_KEY"
```

Here `$INVITE_ID` is a shell variable that she sets to the ID.